# Decision guide: which Google connection suits Claude Tag?

An admin who wants Claude Tag to work with Google content can choose among the options below.

| Need | Choice | Where it is set up |
| :- | :- | :- |
| The quickest setup, with an admin signing in with a Google account that has access to the content | Google sign-in (OAuth) | **Google Drive**, **Google Calendar**, or **Gmail** entry in **Add a connector** |
| A dedicated non-human identity in Google with auditable access | GCP service-account key | **Custom connector** entry in **Add a connector** |
| Domain-wide delegation across a Google Workspace | GCP service-account key | **Custom connector** entry in **Add a connector** |
| One member's own Google content for that member's own tasks | The member's personal claude.ai Google connector | Separate from the Claude Tag connector |

The two admin routes end in the same kind of result: a credential plus an allowed-websites rule for the Google hosts that the connector uses. The resulting connector talks to Google's HTTP APIs.

Choosing Google sign-in raises a second decision, which is the account to sign in with. The admin's own account is the wrong pick, since everyone in a channel where the connector is on could have Claude read anything that account sees in Drive, Calendar, and Gmail. A dedicated account like `claude@yourcompany.example.com` has no access until specific folders and calendars are shared with it, and Google's audit log records its activity under its own identity.

The personal connector has its own limits. It applies in one-to-one DMs, and in a channel Claude uses it only for its owner's tasks once that member has allowed it.